Pure black with pure white text was the first guess of a developer styling a "Log in with Claude" button for a film-review site's dim cinema-style header. The developer also lightened the logo so that it would stand out.

Both guesses miss the specification. The dark Claude button for Claude Platform OAuth has background `#141413`, text `#FAF9F5`, border `#73726C` and hover background `#262624`. Its logo is `#D97757`, the same color as on the light button, so the logo is never recolored for a dark page. These colors are fixed; only the button's size and the choice of light or dark may change.

In HTML, no hex codes need typing: `class="claude-button claude-button-dark"` applies them through the button CSS that Anthropic provides. Claude Platform OAuth is a Beta Service, which means it can change and might not be suitable for production use.